**`toolset_name` has two jobs: dispatch and echo**

`toolset_name` is a field on Claude API `tool_use` blocks for members of the computer use and browser use toolsets, with the value `"computer"` or `"browser"`. On those blocks, `name` is the member being called, for example `screenshot` or `navigate`. Its first job is routing: choose the handler from `toolset_name` and `name` together. Its second job comes in the reply, where the `tool_result` must repeat the same `toolset_name` value, or the member result is rejected.